The Claude Cookbook notebook "Memory & context management with Claude Sonnet 4.6" (published May 22, 2025) is a Python notebook, and its setup creates a virtual environment, activates it, installs dependencies and prepares an environment file:

```bash
python -m venv .venv
source .venv/bin/activate   # macOS/Linux
# or: .venv\Scripts\activate   # Windows
pip install -r requirements.txt
cp .env.example .env
```

After the copy, edit `.env` and add `ANTHROPIC_API_KEY`. The key is obtained from https://console.anthropic.com/. VSCode users also select `.venv` as the kernel.